**`ZoomVideoSDKInitParams`**

`ZoomVideoSDKInitParams` holds the settings passed to `initialize` in the Zoom Video SDK for Windows. In the quick start of the Zoom plugin's `video-sdk/windows` skill, it gets the domain `https://zoom.us`, logging switched on, a log file prefix, and heap memory mode for video, share and audio raw data alike. The call to `initialize` returns a `ZoomVideoSDKErrors` value.

```cpp
ZoomVideoSDKInitParams init_params;
init_params.domain = L"https://zoom.us";
init_params.enableLog = true;
init_params.logFilePrefix = L"zoom_win_video";
init_params.videoRawDataMemoryMode = ZoomVideoSDKRawDataMemoryModeHeap;
init_params.shareRawDataMemoryMode = ZoomVideoSDKRawDataMemoryModeHeap;
init_params.audioRawDataMemoryMode = ZoomVideoSDKRawDataMemoryModeHeap;

ZoomVideoSDKErrors err = video_sdk_obj->initialize(init_params);
```